The backend of a wedding-photography studio calls AWS under an IAM role, and that role can create a photo-culling agent without trouble. To save effort, the developer plans to clone its policy for the role that the agent's runs will use.

A clone won't match what is needed. Claude Managed Agents on Amazon Bedrock (beta) involves two roles with separate jobs. One supplies the AWS credentials that sign the backend's requests. The other is the role that a session runs as, named by the agent's `execution_identity` unless the session names another. The permissions that these roles need are different.

Claude Managed Agents also has `bedrock:` IAM actions of its own, so both policies should be written with those in mind. AWS's guide to Claude Managed Agents lists the permissions for the signing role and for the session's role, and the developer can build each policy from that list.